**The shape of a `resources/read` result in MCP**

In the Model Context Protocol (MCP), a client reads a specific resource by sending its URI to the server in a `resources/read` request. Under protocol version 2026-07-28, the result that the server returns is described by the type `ReadResourceResult`. Four of its fields are required: `resultType` (a string), `ttlMs` (a number), `cacheScope` (either `"public"` or `"private"`) and `contents`. The `_meta` field, a `ResultMetaObject`, is optional, and the object may carry additional keys beyond the named ones.

The resource's data travels in `contents`. This field is an array, and each item in it is either a `TextResourceContents` or a `BlobResourceContents`, so a client has to handle both kinds. The following result for a Rust source file has one text item:

```json
{
  "resultType": "complete",
  "contents": [
    {
      "uri": "file:///project/src/main.rs",
      "mimeType": "text/x-rust",
      "text": "fn main() {\n    println!(\"Hello world!\");\n}"
    }
  ],
  "ttlMs": 60000,
  "cacheScope": "private"
}
```

The item gives the file's URI, its MIME type and its text. The last two fields are caching hints that cover the response.

`resultType` has a different job: it indicates the type of the result, which lets the client determine how to parse the object. A server that implements version 2026-07-28 MUST include it. Servers on earlier protocol versions do not send the field, and a backward-compatibility rule covers them: when a client receives a result from such a server, it MUST treat the absent `resultType` as `"complete"`. The same field, with the same two rules, appears on `ListResourceTemplatesResult`, the result of `resources/templates/list`.